The build for a brewery's tasting-notes generator broke after only the middle number of its Claude library version changed. The failing line used a class that a developer had found through auto-complete but had never seen in any guide.

This matches a stated exception in how the Anthropic Java SDK is versioned. The package generally follows SemVer (semantic versioning), but two kinds of backward-incompatible change may ship in minor versions:

1. Changes to library internals that are technically public but not intended or documented for external use.
2. Changes that aren't expected to impact the vast majority of users in practice.

The brewery's class falls under the first kind: being `public` in Java doesn't make it a supported interface. The fix is to move that code to documented APIs and run the tests when raising the version in the dependency line:

```kotlin
implementation("com.anthropic:anthropic-java:3.27.0")
```